**I came across the name Sheconomy in connection with Claude. What was that project, and who did the work?**

Sheconomy is an organization that Pacific Community Ventures (PCV) worked with through the Radiant Data Hub, its program for strengthening the data and AI capabilities of other mission-driven investors. As PCV's Chief Data Officer Sachi Shenoy described it in June 2026, Sheconomy's founder, Janine, wanted to model what today's world would look like if, back in 1925, women had earned just as much as men and been just as represented in the economy and politics. PCV used Claude to help tie historical economics research together into the data-backed headlines behind Sheconomy's national campaign.